**Department profiles: Claude at Jamf in HR, Marketing and Enterprise Transformation**

Anthropic's case study of Jamf, a software company that manages and secures Apple devices, describes three departments in detail.

*HR* led the company with 21 implemented use cases and a pipeline of 55 more. Those 21 alone accounted for an estimated ~838 hours saved per month, at a point when the 15 other departments had not finished their documentation. Automated new hire data ended five years of manual copying and pasting from another software tool. A monthly policy review Skill flags compliance deadlines across regions before they are missed. An HR virtual agent deflects Tier 0 inquiries before they reach the service desk. Many of these were created by non-technical employees.

*Marketing* stood out for execution speed. Of the use cases it submitted, 62.5% were in production, one of the highest conversion rates at Jamf. Competitive intelligence, SEO optimization, personalized social content at scale and AI-powered live chat were all live.

*Enterprise Transformation* is a 15-person team of strategic program managers. Its distinguishing figure was the share of builders: Skills creators made up 60% of the team's licensed users.

Across the company, 208 employees were actively creating and sharing reusable Claude Skills, with HR, Legal and Enterprise Transformation among the departments represented. Jamf's license count went from 1,000 to 2,000 in two months.